**Settings of the local Microsoft 365 connector**

The local Microsoft 365 connector in Claude Desktop on 3P has five settings in the Enterprise Admin Console and the in-app configuration window. **Tenant ID** holds the Directory (tenant) ID, and **Client ID** holds the Application (client) ID of the local-mode Entra app. **Azure cloud** is `global` by default, or `us-gov-high` or `us-gov-dod`. **Access** is left empty for standard read access or lists scopes explicitly. **Sensitivity labels** is left empty or lists the labels to block.